Priya asked one background Claude Code task to leave a comment on a teammate's pull request and another to merge an approved one. The first task's row now shows the pull request number, while the second shows nothing, although the merge went through.

In agent view, Claude Code's research-preview list of background sessions opened with `claude agents`, a session that works on an existing pull request is linked to it with a label at the row's right edge. When Claude edits, comments on, closes, or marks a pull request ready with `gh`, Claude Code links the pull request that the command's own output names. A `gh` command whose captured output names no pull request creates no link. The common case is `gh pr merge`, which prints its result only to an interactive terminal. That explains the empty spot on Priya's second row.